Lena, a product manager at a recipe-sharing startup, wants to see who signed up this month. The data lives in Supabase, and she is unsure what she would need to set up or type in Claude Code to get it.

With the Supabase plugin for Claude Code, the order is simple: she first connects her Supabase account, then gives prompts in natural language. One example prompt on the plugin's marketplace listing fits her case exactly: "Run a SQL query to get all users created this month". The listing suggests four others: "List all my Supabase projects", "Generate TypeScript types for my database schema", "Show me the logs for my Edge Functions", and "Create a new migration to add an email column to the users table". Each is an ordinary sentence, used after the account is connected.